**`inference.provider` affects more than routing**

`inference.provider` sets the destination of model calls on a self-hosted Claude Managed Agents server, and some tools and agent settings depend on it too. The values are `anthropic`, `bedrock`, `vertex`, `foundry`, and `gateway`. Because of that dependence, look up feature support by inference provider before you settle on a value, and compare it with the tools and settings that your agents use.